**`ANTHROPIC_OPEN_TELEMETRY=false` and the `open_telemetry` switch**

`ANTHROPIC_OPEN_TELEMETRY=false` is the environment form of the Anthropic SDK's on/off switch for OpenTelemetry spans, which are on by default. In code the switch is the `open_telemetry` option, which turns spans off for one client, for example when another library already traces the SDK. Go uses `option.WithoutOpenTelemetry()`, Rust uses `.open_telemetry(false)`, C# names the option `OpenTelemetry`, and TypeScript, Java and PHP name it `openTelemetry`. Python passes `False`:

```python
from anthropic import Anthropic

quiet_client = Anthropic(open_telemetry=False)
```